# `REPL` in `disabledBuiltinTools`

`disabledBuiltinTools` is the Claude Desktop on third-party (3P) key that removes tools from Code sessions, and adding `REPL` to it keeps Code Mode off. Code Mode is the experimental Claude Code feature in which Claude writes scripts that call its tools. One exception remains: a session that already runs in Code Mode on an SSH host can stay in Code Mode until the user archives or deletes the session.